**Every Claude Tag API endpoint gives me 404. Is the API down, or do I have the URLs wrong?**

Probably neither. The Claude Tag API is in beta and is available to Claude Enterprise organizations only. When either prerequisite is unmet, every endpoint returns `404`, including a plain request to list your workspaces.

First, confirm that each request carries the beta header:

```text
anthropic-beta: experimental-claude-tag-2026-10-21
```

Second, check that your organization is a Claude Enterprise organization, because the other cause is that the API isn't enabled for it. A missing header is easy to misread here, since it shows up as "not found" on all endpoints instead of on one particular resource.